**Worked example: tracing a reported checkout bug with the LogRocket plugin for Claude Code**

Suppose a developer hears that users are hitting errors at checkout. The marketplace listing of the LogRocket plugin for Claude Code names this kind of work, investigating user-reported bugs by searching and watching session replays, among the things the plugin does without leaving the terminal. The same list includes identifying regressions after deployments, surfacing high-impact issues and analyzing feature usage patterns.

**Step 1: start broad.** The developer asks Claude, "What are the top issues affecting users this week?" For open-ended investigation like this, the listing recommends natural language and says that the plugin routes to the right tool.

**Step 2: narrow the search.** Next comes "Find sessions where users hit errors on the checkout page in the last 24 hours". Targeted debugging gets more precise results, the listing says, when the prompt is specific about URLs, user identifiers, time ranges and custom events. The plugin's filtering tool is `find_sessions`, which selects sessions by user, URL, timeframe or events. Had the report concerned signup, the developer could have asked, "Show me sessions with rage clicks on the signup form".

**Step 3: inspect one session.** With a user identified, the developer can follow another example prompt from the listing: "Watch the session for user jane@example.com and tell me what went wrong". Examining specific session details and user behavior is the purpose of the `watch_sessions` tool.

**Step 4: bring in the backend.** Finally, the developer combines the LogRocket data with backend observability tools, which the listing suggests for comprehensive end-to-end debugging.